Configurations carried forward, in a measured latency search on a Claude API workload, are the pairings of model, effort level and thinking setting that survived the sweep. Each one is run with each combination, which is a set of latency changes switched on together, and all the results go into one table. The repetition is needed because a change measured on one Claude model gives only an estimate of its effect on another model.